When Claude goes down a wrong path in Claude Code, the session holds two kinds of material: file reads that remain useful and a failed attempt that does not. Replying "that didn't work, try X instead" leaves both in the context. Going back to the point just after the files were read, then prompting again with the lesson from the failure, keeps the reads and drops the attempt. Anthropic's guide "Using Claude Code: session management and 1M context" (April 15, 2026) says this may be the better move, and the tool for it is rewind (double-Esc or `/rewind`).